Forty low scores came out of the latest test of a museum audio-guide writer built on Claude, and the team plans to rewrite the prompt to fix all of them. Before that, someone should ask why each case failed, and the score column cannot answer.

The test is an eval: a set of inputs, a runner that sends each one through the app, and a grader. A trustworthy eval runner attaches a failure class to every failed attempt, chosen from four:

- refusal
- harness or serving error
- timeout
- genuine failure

A zero from a refusal looks the same as a zero from a serving error or a weak answer, yet zeros with different causes need different handling. With the class recorded alongside each attempt, the museum team can separate real model failures from plumbing trouble before deciding what to change.